**Q: Can I commit `CLAUDE_CODE_DISABLE_ATTACHMENTS` to my repo's `.claude/settings.json`?**

It won't take effect from there on Claude Code 2.1.290 or later. That release, dated October 5, 2026, changed the variable so that a repository's `.claude/settings.json` can no longer set it. Moving it to `.claude/settings.local.json` doesn't help, since the change covered that file too.

Three places can still set `CLAUDE_CODE_DISABLE_ATTACHMENTS`: your shell, your user settings, and managed settings. If you had it in either repository file before the update, move it to one of those three.